**So I called `toolRunner(...)` on my Claude Managed Agents session and got an object back. What do I do with it? How would I notice a tool failing, and how do I shut it down?**

In the TypeScript SDK, the session tool runner, which executes allowed custom tool calls for you, is an async iterable of tool calls. Consume it with `for await`. Each call exposes `name` and `isError`, which is enough to log failures:

```typescript
// runTests is a tool defined with betaZodTool
const runner = client.beta.sessions.events.toolRunner(session.id, { tools: [runTests], maxIdleMs: 0 });

async function runTools() {
  for await (const call of runner) if (call.isError) console.error(`${call.name} failed`);
}
```

Call `runner.abort()` to stop it. A good moment is when your own event loop, running alongside, has finished following the turn.